Picking a starting frame per segment is the main design job when prompting a multi-segment video, because the small movements do not have to be requested. Breathing, slight turns of the head, hand gestures and ambient parallax are supplied by Seedance 2.0 reference-to-video (R2V) on its own, and the remainder can be left to the model. This is the position of the QuickDesign skill in the anthropics/claude-plugins-community repository, stated in its file `first-frame-not-camera-motion.md`.